**Q: Can you show me what "hardcoding" versus "using a formula" looks like in code, as the claude-agent-sdk-demos xlsx skill defines it?**

The `xlsx` skill in Anthropic's Excel demo pairs wrong and correct versions. This one is marked wrong because Python computes the total and only the resulting number lands in the cell:

```python
total = df['Sales'].sum()
sheet['B10'] = total  # Hardcodes 5000
```

It likewise rejects a growth rate and an average computed in Python. The correct versions assign formula strings so that Excel does the calculation:

```python
sheet['B10'] = '=SUM(B2:B9)'
sheet['C5'] = '=(C4-C2)/C2'
sheet['D20'] = '=AVERAGE(D2:D19)'
```

These give a total, a growth rate and an average, in that order.